**Page images and extracted text in Claude's PDF support**

Claude's PDF support, available on all active Claude models such as `claude-opus-5-6`, turns each document into two parallel streams. The system renders every page as an image, extracts that page's text, and supplies the text beside the image. Because the model sees both, a question can target a chart, a diagram or other non-textual content as easily as a paragraph. The feature relies on Claude's vision capabilities, so the limitations and considerations that apply to other vision tasks apply to PDFs too.